**Q: We haven't settled the comp band or whether the role can be flexible on location. Should I hold off on writing the spec in Claude Cowork until those are decided?**

Waiting isn't necessary. Run the intake in Claude Cowork and end your prompt by asking it to write the role spec in your standard format and "list what's still open for the recruiter." Requesting the open questions separately keeps undecided items, like your comp band and location flexibility, out of the role spec. They land on a short list instead, which you can take to the live sync with the recruiter.